`toolset_name` is echoed only by member results when you use the computer use or browser use client toolsets in the Claude Messages API; results for other tools do not echo it. A member is one of the Anthropic-defined tools that a toolset entry such as `computer_toolset_20260801` declares and that your application executes. If a turn holds several member calls, they form a batch action, and your application runs them in order.